`add_dirs` (`additionalDirectories` in TypeScript) and `cwd` hold local paths in a Claude Agent SDK configuration. A migration to Claude Managed Agents (beta) replaces both options with session resources: you upload or mount the files so that the session has them. The change follows from where the work happens, since built-in tools in Managed Agents run inside the session sandbox against `/workspace` rather than in your process against your filesystem.